**The `tsconfig.json` in the mcp-builder Node/TypeScript v2 guide**

The mcp-builder skill in the anthropics/skills repository includes a guide to building Model Context Protocol (MCP) servers with v2 of the MCP TypeScript SDK, at `skills/mcp-builder/reference/node_mcp_server_v2.md`. Its recommended `tsconfig.json` targets ES2022, uses `Node16` for both modules and module resolution, and compiles everything under `src` into `dist`. Six boolean options are switched on, among them `strict`.

```json
{
  "compilerOptions": {
    "target": "ES2022",
    "module": "Node16",
    "moduleResolution": "Node16",
    "lib": ["ES2022"],
    "outDir": "./dist",
    "rootDir": "./src",
    "strict": true,
    "esModuleInterop": true,
    "skipLibCheck": true,
    "forceConsistentCasingInFileNames": true,
    "declaration": true,
    "sourceMap": true
  },
  "include": ["src/**/*"]
}
```